TestChimp MCP performs two checking tasks, according to its listing in the Claude marketplace. First, it flags agent-patched tests, meaning tests that an agent has changed, for human review. Second, it checks release readiness, and it does so against two things: verified tests and open issues. Both tasks belong to the QA workflow that TestChimp gives Claude for a repo.